**Q: I keep mixing up Anthropic's "inbound" and "outbound" IP lists. Whose point of view is that, and are the addresses stable?**

The labels describe traffic as Anthropic sees it. Outbound addresses are the ones Anthropic connects from when it reaches your systems, such as an MCP server you run. Inbound addresses are the destinations your network connects to for the Claude API, Claude Console, and claude.ai, including Team and Enterprise plans.

Both sets are fixed IP addresses, and they don't change without notice. They aren't exhaustive, though, because some traffic uses other addresses. A quick check is to ask who opens the connection: if Anthropic does, look at the outbound list, and if your network does, look at the inbound list.